Taktile's connector for Claude gives access to decisions in Taktile, a platform that financial services teams use for automated decisions. Its Claude marketplace listing says a user can find any decision, read that decision's inputs and its outcome, and compare versions. These lookup abilities sit alongside the connector's features for editing draft decision logic and working with cases and agents.